# Agentic Coding in 2025, as Described by Anthropic's Trends Report

The 2026 Agentic Coding Trends Report is a guide that Anthropic published on claude.com. It names eight trends that the company predicts will define agentic coding in 2026, and it says those predictions were inspired by Anthropic's own experiences working with customers. Agentic coding here refers to software development carried out with coding agents, which are AI systems that take on programming work.

Before making its forecasts, the report describes the year that came before them. In Anthropic's account, 2025 was when coding agents changed status. They had been experimental tools, and during that year they became production systems. The report describes these systems as ones "that ship real features to real customers."

The report also states what engineering teams learned about the scope of work that AI can take on. Teams discovered, it says, that AI can now handle entire implementation workflows. It lists four activities as part of those workflows:

- writing tests
- debugging failures
- generating documentation
- navigating increasingly complex codebases

These statements differ in tense and in kind. The move into production and the discovery about implementation workflows are written in the past tense, as things Anthropic says have already happened. The eight trends look ahead to 2026 and are offered as predictions. Both the retrospective and the forecast are Anthropic's own claims.